Most nights, a hiking-trail guide's bulk description job finishes with nothing declined. The developer wants a follow-up step that resends declined items as one group and does nothing on the clean nights.

For Claude Message Batches, which have no server-side fallback, the Python SDK pattern builds a list and submits it only if it has items. Each item keeps the original `custom_id` and adds `params` with `model`, `max_tokens` and `messages`. Here `client` is an `anthropic.Anthropic()` instance, `batch_id` names the ended batch, and `prompts` maps IDs to the original text.

```python
retries: list[Request] = []
for entry in client.messages.batches.results(batch_id):
    result = entry.result
    if result.type == "succeeded" and result.message.stop_reason == "refusal":
        retries.append(
            {
                "custom_id": entry.custom_id,
                "params": {
                    "model": "claude-opus-4-8",
                    "max_tokens": 1024,
                    "messages": [
                        {"role": "user", "content": prompts[entry.custom_id]},
                    ],
                },
            }
        )

if retries:
    batch = client.messages.batches.create(requests=retries)
```

The `if retries:` guard means no second batch is created when no request was refused.